Ben owns a US dog grooming salon and has no idea what tax bracket he is in. He still needs a payment figure to bring to his accountant.

The tax-season-organizer skill in Anthropic's Small Business plugin tells Claude to compute federal income tax with the bracket rate suited to the business type and estimated annual income. It defaults to 22% unless the user gives their bracket, and Claude must note that assumption explicitly. Two steps follow:

```
Total annual liability = federal income tax + SE tax
Quarterly payment = (total annual liability − payments made) ÷ quarters still ahead
```

SE tax is self-employment tax. Suppose Ben's total annual liability comes to USD 20,000, he has paid USD 6,000, and two quarters are still ahead. His quarterly payment is USD 7,000, with the 22% default flagged so his accountant can adjust it.